**What a team can expect from reminding a silent agent**

A team deciding whether to add update prompts to a coding agent has two figures to weigh, both from Anthropic's testing on Claude Opus 5.5. Cost did not move measurably. Long silent stretches, in which the user sees nothing while tools run, appeared in roughly half the share of coding tasks that they had without the prompts. The technique measured was the quiet-agent reminder, a beta pattern that sends a turn-scoped system message after several silent steps.